**Two kinds of stop during an auction**

A live-auction listing tool has an agent that sometimes pauses to get guidance from a stronger model. When a lot is about to open, the operator wants to drop that request and let the agent finish without it.

Claude Managed Agents (beta) runs each consultation with the advisor model in its own thread, named `anthropic.advisor`, so the interrupt can be aimed. A `user.interrupt` event that carries the advisor thread's `session_thread_id` abandons only that consultation. A session-level `user.interrupt` sent during a consultation terminates the advisor thread, and no advice is delivered. The targeted form suits the operator's button.

No recovery code is needed for the turn. An interrupted or failed consultation never fails the agent's turn: the agent receives a generic notice that the consultation failed and continues. On Amazon Bedrock, advisor models are not available.